**Managing a long conversation in Claude Code**

As a Claude Code conversation grows, it takes up more of the context window. To see what is occupying that space, run `/context`. To recover room, have the conversation summarized with `/compact`. For a quick question on the side, one that should stay out of the conversation history altogether, start your message with `/btw` instead of asking it as an ordinary message.